Midway through adding cost estimates to a catering-quote generator, Wen's coding agent gets an error from its Claude documentation lookup and announces that it will rely on remembered prices instead. Wen wants today's figures.

The lookup that failed was a call to the Claude Platform docs MCP server, the recommended route to platform.claude.com docs. A second route exists for two cases: the server's tools are not available in the session, or a call to one of them fails. In either case, a web fetch tool or `curl` can read the docs directly, and docs URLs ending in `.md` return Markdown:

```bash
curl https://platform.claude.com/docs/en/about-claude/pricing.md
```

The agent should try the fetch rather than assume that it is blocked. Wen adds that fallback to the agent's instructions and has it run the command above.